# Reference card: Bedrock entry points in five Anthropic SDKs

Each Anthropic SDK has its own way to reach Claude on Amazon Bedrock's `bedrock-runtime` endpoint.

| Language | Import | Construction |
| :-- | :-- | :-- |
| Python | `from anthropic import AnthropicBedrock` | `AnthropicBedrock(aws_region="us-west-2")` |
| TypeScript | `import AnthropicBedrock from "@anthropic-ai/bedrock-sdk"` | `new AnthropicBedrock({ awsRegion: "us-west-2" })` |
| Go | `github.com/anthropics/anthropic-sdk-go/bedrock` | `anthropic.NewClient(bedrock.WithLoadDefaultConfig(context.Background()))` |
| Java | `com.anthropic.bedrock.backends.BedrockBackend` | `AnthropicOkHttpClient.builder().backend(BedrockBackend.fromEnv()).build()` |
| C# | `Anthropic.Bedrock` | See the code below |

**Credentials.** The Go and Java forms draw on the default AWS credential provider chain. Python and TypeScript can rely on the default providers too (`~/.aws/credentials`, or `AWS_ACCESS_KEY_ID` and `AWS_SECRET_ACCESS_KEY`). They also accept explicit keys: `aws_access_key` / `aws_secret_key` and `awsAccessKey` / `awsSecretKey`. Add `aws_session_token` or `awsSessionToken` for temporary credentials.

**Generating text.** Python and TypeScript share the call `client.messages.create`, with a model such as `global.anthropic.claude-opus-4-6-v1`, `max_tokens` and `messages`. Their region argument determines which AWS region gets the request.

**C#.** The credentials helper is awaited and guarded, and LINQ pulls the text out of the response:

```csharp
using Anthropic.Bedrock;
using Anthropic.Models.Messages;

AnthropicBedrockClient client = new(
    await AnthropicBedrockCredentialsHelper.FromEnv()
    ?? throw new InvalidOperationException("AWS credentials not configured.")
);

var response = await client.Messages.Create(new MessageCreateParams
{
    Model = "global.anthropic.claude-opus-4-6-v1",
    MaxTokens = 256,
    Messages = [new() { Role = Role.User, Content = "Hello, world" }],
});

var texts = response.Content
    .Select(block => block.Value)
    .OfType<TextBlock>()
    .Select(textBlock => textBlock.Text);
Console.WriteLine(string.Join("", texts));
```

**Version warning.** Claude Opus 4.6, like other models numbered 4.6 or lower, doesn't support API version `2026-10-21` on Bedrock. The latest SDK sends that version by default, so pin the last major version released before it.